A freelance developer has been hired to connect a tutoring company's booking site to Zoom. She would like a machine-readable description of the API so a tool can write the client code for her, and she wonders whether Zoom publishes one.

It does, with a caveat. The partner-built Zoom plugin for Claude, in the GitHub repository anthropics/knowledge-work-plugins, includes an OpenAPI reference in its `rest-api` skill. It explains that Zoom provides OpenAPI specifications for API client generation and tooling integration. There are two official files, one for Zoom API v2 and one for the legacy Zoom API v1, and the reference marks both as deprecated. Both are Swagger 2.0 JSON. The v2 file was last updated in November 2018. She can still download a spec and generate from it, but the reference says Zoom recommends its official client library, Zoom Rivet, instead.